When a learner pastes a sentence into a language-study app, Claude may request several dictionary lookups in one reply. The developer's draft appends a separate user turn for every definition and adds Claude's reply last. A colleague asks what the history is supposed to look like.

For a manual tool loop on the beta messages API, the Anthropic Java SDK pattern adds exactly two messages per iteration, in this order:

```java
createParamsBuilder
    .addMessage(response)
    .addUserMessageOfContentBlockParams(toolResults);

response = client.beta().messages().create(createParamsBuilder.build());
```

`addMessage(response)` goes first and records Claude's `BetaMessage` unchanged, thinking blocks included. The second call adds a single user message. Its argument, `toolResults`, is a `List<BetaContentBlockParam>` holding one `tool_result` for each `tool_use` block, where a `tool_use` block is Claude's request and a `tool_result` is the app's answer. Three lookups therefore produce three results inside one message.